**Q: We have a 200-page product manual that our support bot sends to Claude on nearly every call. Is there a way to hand it over once and just point to it afterwards?**

Yes, the Claude Files API does this. You upload the manual one time, and the upload returns an ID. Later Messages API requests refer to the file by putting that ID in the `file_id` field of a content block, so the same file is not re-uploaded across calls. In the TypeScript SDK, where `uploaded` is the object returned by `client.files.upload`, the block looks like this:

```typescript
{
  type: "document",
  source: { type: "file", file_id: uploaded.id },
}
```

The content is still billed as input tokens when a message uses it. The Files API is not available on Amazon Bedrock or Google Vertex AI.